**We separate teams by workspace, and now we're adding Google Cloud and Bedrock. Does Managed Agents security behave the same on each platform?**

Not entirely. Claude Managed Agents is in beta, under the header `managed-agents-2026-04-01`, on four platforms: the Claude API, Amazon Bedrock, Claude Platform on AWS, and Claude Models on Google Cloud (Anthropic managed). Both of your additions need a closer look.

For Claude Models on Google Cloud (Anthropic managed), understand how access works through Google Cloud IAM before you rely on workspaces to limit access. That bears directly on your team separation.

For Amazon Bedrock, some security settings aren't available and others have different defaults, so check what differs first. AWS's page "Security and IAM roles for Claude Managed Agents" covers what you secure there.